`client.beta.agents`, `client.beta.environments`, and `client.beta.sessions` are used in that order when a Claude Agent SDK program is ported to Claude Managed Agents (beta) in Python. Step one is `client.beta.agents.create(...)`, and step two is `client.beta.environments.create(...)`. Both happen once, and later sessions reuse the results. Step three builds a session from them:

```python
session = client.beta.sessions.create(
    agent={"type": "agent", "id": agent.id, "version": agent.version},
    environment_id=environment.id,
)
```

Step four is to stream the session's events and send your own.